**Q: If I open loopback for srt on Windows, the domain allowlist still controls everything that leaves the machine, right?**

No. With loopback open (`network.allowLocalBinding` on, installed with `--allow-loopback`) in Anthropic Sandbox Runtime (srt) on Windows, which is alpha, any service listening on the machine's loopback becomes reachable by sandboxed commands. That covers `127.0.0.0/8` and `::1`, on TCP and UDP ports, with port `1` as the only exception. It does not matter who started the service or when. If one of those services is a local proxy or forwarder that carries traffic off the machine, a sandboxed command can use it, and the domain allowlist does not cover that traffic.